Anthropic's example design brief for Claude Opus 4.8 describes a desktop landing page for a supplement brand called AEFRM, and it uses exact values in place of vague wishes. Cards, buttons, inputs and media frames all get a 4px corner radius. Sub texts are set in Alumni Sans SC. Button hovers use `transition: all 160ms ease out`. The page runs in a stated order: hero, benefit grid, formulation or ingredients, then CTA. The brief closes by limiting color:

```text
Color palette should stay within this range:
#E9ECEC, #C9D2D4, #8C9A9E, #44545B, #11171B.
```